A game developer, Oleg, starts Claude Code on a stripped-down Windows build machine and gets this message: "Claude Code on Windows requires either Git for Windows (for bash) or PowerShell". He reads it as a demand for Git and starts drafting a software request for it.

Git for Windows is optional for Claude Code. When Git Bash, the bash shell that comes with Git for Windows, is absent, Claude Code uses its PowerShell tool. The error therefore appears only when Claude Code found neither of the two shells.

Oleg needs just one of them. Installing PowerShell 7, which provides `pwsh`, clears the error with no Git involved. Installing Git for Windows also clears it and enables the Bash tool. If he believes Git is already on the machine, the problem is that Claude Code isn't finding it, and `CLAUDE_CODE_GIT_BASH_PATH` can point to it.